**I'm new to this. How many failing examples does my analysis set need, and can I just grab the bad ones?**

When you hill-climb a Claude-powered app (change it, rerun a fixed eval, repeat), the train slice is the set of cases whose transcripts the analyzer reads to propose each change. It needs enough failures to show a pattern, which means a handful to a couple dozen. Get them by making the randomly drawn train slice big enough, and don't hand-pick the worst cases into it. You lose nothing by doing it this way, because the analyzer can still focus its attention on the failing cases inside that random train set.